**Authentication for Update Federation Rule**

The Claude API's Update Federation Rule endpoint, `POST /v1/organizations/federation_rules/{federation_rule_id}`, requires an OAuth access token that carries the `org:admin` scope. Such a token comes from one of two places: the `ant auth login` command run with that scope, or a workload identity federation rule, which mints OAuth tokens for an external OIDC identity. Admin API keys are not accepted by this endpoint.

```bash
ant auth login --scope org:admin
```